Order matters when attaching an organization's own encryption key to a Workspace on Claude Platform on AWS: if the key policy uses the compartment condition, the Workspace's `compartment_id` (its encryption compartment identifier) must be in the policy first. The reason, according to the documentation of the Anthropic Terraform provider's `anthropic_workspaces` data source, is that the key is validated against the Workspace's own value at attachment, with no separate validation value. For organizations not on Claude Platform on AWS, the required customer-managed encryption key (CMEK) configuration in the CMEK integration guide does include a separate value used during key validation.